Sofia is the only engineer on a contract-drafting product whose Model Context Protocol (MCP) server uses WorkOS AuthKit. A customer wants its lawyers admitted through the firm's own sign-in, and she has blocked out a sprint to rewrite her server's token handling.

She may not need the rewrite. WorkOS AuthKit supports the accepting role in the MCP Enterprise-Managed Authorization extension: it accepts an ID-JAG (Identity Assertion JWT Authorization Grant) issued by the customer's identity provider, which the MCP client exchanges for an access token. WorkOS calls this Cross App Access and enables it per environment on request. After that, no server code changes are needed.

Two limits matter. The support is in early access, and it is not supported with Standalone MCP Auth. Sofia confirms that she does not use Standalone MCP Auth, then asks WorkOS to enable Cross App Access for each environment.